Discernment-nudge, a skill in Anthropic's anthropics/skills repository, tells Claude to withhold its closing follow-up questions for several light kinds of request. Creative writing is one, covering poems, stories, brainstorming and drafting copy, because the user is the judge of whether it's good and there is nothing to verify. Casual conversation is another: greetings, small talk and opinion swapping. Simple lookups are also skipped, such as unit conversions, definitions or "what year did X happen," where the answer is trivially checkable or not worth a reflection ritual.